**Q: Format for a tool definition in an MCP sampling request?**

An entry in the `tools` array of a Model Context Protocol `sampling/createMessage` request carries a `name`, a `description` and an `inputSchema` that lays out the arguments:

```json
{
  "name": "get_weather",
  "description": "Get current weather for a city",
  "inputSchema": {
    "type": "object",
    "properties": {
      "city": { "type": "string", "description": "City name" }
    },
    "required": ["city"]
  }
}
```

This definition takes one required string argument, `city`. Definitions are scoped to the sampling request and don't need to correspond to registered tools. Send them only to clients that declared the `sampling.tools` capability. Sampling, the feature that lets a server request LLM generation through the client, is deprecated as of protocol version `2026-07-28`, and new implementations SHOULD NOT adopt it.